`inference_geo: "us"`, placed in the `model` object when a Managed Agents (beta) agent is created, pins the geography that serves that agent's model requests to `"us"`. The only other accepted value is `"global"`. The field is honored in a second place too: when it appears in a per-session `model` override, it is applied to that session.

```python
# Python: `model` on client.beta.agents.create
model = {"id": "claude-opus-5-6", "inference_geo": "us"}
```